# Design Note: Per-Model Values for a Long-Document Assistant

Our assistant answers questions about a long manual held in a prompt cache. It runs on Claude Sonnet 4.6 and may move to a current Claude model, so three values are stored per model.

**Cache read rate.** Prompt caching prices reads as a share of base input price, and the share varies. Claude Sonnet 4.6 reads at $0.30 per million tokens (MTok), which is 10% of $3. Its writes cost $3.75 / MTok for the 5-minute cache and $6 / MTok for the 1-hour cache. Candidate models work out as follows:

| Model | Input / output per MTok | Read share | Read per MTok |
| :--- | :--- | :--- | :--- |
| Claude Fable 5.2 | $8 / $40 | 2.5% | $0.20 |
| Claude Opus 5.6 | $4 / $20 | 5% | $0.20 |
| Claude Sonnet 5.6 | $2 / $10 | 5% | $0.10 |

The 2.5% share also applies to Claude Mythos 5.2, Fable 5.1 and Mythos 5.1, and 5% to Opus 5.5 and Sonnet 5.5. The three tabled models keep adaptive thinking always on. Claude Haiku 5.5, priced from $0.10 / $0.50, has adaptive thinking too.

**Words per token.** Every candidate offers a 1M-token context and 128K synchronous output. One million tokens is about 555k words (2.5M Unicode characters) on the tokenizer introduced with Claude Opus 4.7, against about 750k words on models before it.

**Reliable knowledge cutoff.** This date marks how far a model's knowledge is most extensive and reliable. Claude Sonnet 4.6 reaches August 2025, although its training data cutoff is January 2026. Claude Fable 5.2 and Haiku 5.5 reach June 2026, while Opus 5.6 and Sonnet 5.6 reach October 2026.